The `performance-insights` skill in Anthropic's anthropics/commerce-agents repository opens with its aim: "Give the operator a takeaway they can act on, the figure behind it, and the comparison it rests on, and say which reads it came from." The instruction is addressed to the merchant agent, which a business's staff use to run the back office. An answer therefore has four parts: the takeaway, its figure, its comparison and the reads behind it.